For one hour on Dec 17, 2026, from 11:00 AM until 12:00 PM PT, Anthropic planned a live session in which the people who built the Claude Duet app would present it and then take questions in a live Q&A at the end. Anthropic announced that webinar under the name "Meet Claude Duet: Your Proactive Agent for Work."